**The four execution states of a Managed Agents thread**

Code that branches on the execution state of a Managed Agents session thread in the Claude API (beta) has four values to handle: `"idle"`, `"running"`, `"terminated"` and `"rescheduling"`. `"archived"` is not among them, and the time of archiving is kept in a separate field, `archived_at`. The current state is read from the thread object's `status` field:

```json
"status": "idle"
```